**Drawing a diff view without computing the diff**

A developer named Aleksei is building a review panel for a coding assistant. After each change, his code loads the old and new versions of the file and runs its own comparison to find the affected lines.

That comparison is already in the result. In the Claude Agent SDK for Python, the output of the `Edit` tool (the tool that replaces text in a file) includes `structuredPatch`, a list of diff hunks describing the change. Every hunk is a dictionary with four integers, `oldStart`, `oldLines`, `newStart` and `newLines`, along with `lines`, a list of strings.

```python
def show_patch(output: dict) -> None:
    for hunk in output["structuredPatch"]:
        print(f"@@ -{hunk['oldStart']},{hunk['oldLines']} "
              f"+{hunk['newStart']},{hunk['newLines']} @@")
        for line in hunk["lines"]:
            print(line)
```

Since `structuredPatch` is a list, Aleksei loops over it instead of assuming a single hunk.